**A blocked conversation doesn't show up in search**

*One of my chats got stopped by a safety check, and now Claude's search of my past chats skips it. Broken index? Claude Desktop on 3P.*

There is no index of conversation content, since each search scans the session files on the device on demand. What you see is intended. In Claude Desktop 20.3155.0 or later on third-party (3P), Claude's search leaves out a chat or task in which a safety check blocked Claude's reply.

One exception applies: if another attempt got past the block, this rule doesn't leave the chat or task out of the search.